In a photo-editing app, the assistant's available actions follow the screen. When the user moves from cropping to color correction, the code swaps the tool list mid-chat, and some later requests fail with a 400 error.

The cause is a rule of the Claude Messages API. Once a request has been sent, three parts of it should stay unchanged for the rest of the conversation: the `system` field (the system prompt), the `tools`, and the messages already sent. If any of them changes, sending `thinking` blocks back to a model with preserved thinking can return a 400 error. Removing those blocks is no fix, because during tool use `thinking` and `tool_use` blocks must go back as they came. The developer defines cropping and color tools together in the first request, resends that same `tools` list every time, and only appends new messages.